Some conversations on the Claude API normally run with `stop_sequences`, with `output_config.format`, or with a `tool_choice` of type `any` or `tool`. When such a conversation needs its earlier messages summarized, none of those settings can ride along on the summarizing call, because the API rejects a call that has even one of them. The call in question is the on-demand compaction request, sent with `"compaction": {"type": "summarize"}` under beta `compact-2026-09-04`.